**For Zoom Phone call handling, add/update/delete all use `call_handling_setting`, so I expect the read scope to use that same resource name. Does it?**

It doesn't. The granular scopes reference in the Zoom plugin (`anthropics/knowledge-work-plugins`) maps "Get call handling settings" to a list-style OAuth scope, `phone:read:list_call_handling_settings`, with a `list_` prefix and a plural ending.

Your reading of the other three is accurate: adding a setting uses `phone:write:call_handling_setting`, updating uses `phone:update:call_handling_setting`, and deleting uses `phone:delete:call_handling_setting`. All four Call Handling scopes are listed only with an `:admin` or `:master` suffix, so the full read scope is `phone:read:list_call_handling_settings:admin` or `phone:read:list_call_handling_settings:master`.